Evidence sits beside each diagnosis in one of Anthropic's sample triage documents: a pattern carries a count of past sightings and the IDs of the incidents behind it. Those patterns fill a table with the columns "If you see", "And", "It usually means" and "Then". Symptoms and ordered first checks come before the table. After it come Known causes, which refers the reader to a tag in `lessons.md`, and Escalation. This is the layout of `references-card-declines.md`, the fictional card-declines reference in the anthropics/oncall-kit repository.